**Why the token is missing from the response**

An integration test for a restaurant-reservation agent keeps failing. It saves a token, then asserts that the API response contains the same string, and the string is never there.

The test expects something that Claude Managed Agents (beta, header `managed-agents-2026-04-01`) deliberately withholds. Vault credentials, the stored third-party logins that sessions reference by ID, treat the secret values you supply as sensitive, write-only fields. No API response returns them. Five fields are handled this way:

- `token`
- `access_token`
- `refresh_token`
- `client_secret`
- `secret_value`

Those are the names in the Python SDK. Java and PHP use forms such as `accessToken` and `secretValue`, while C# and Go use forms such as `Token` and `ClientSecret`. The developer should drop the assertion, since a secret can be written to a credential but not read back through the API.